A network administrator at a publishing house is writing restrictions for an agent that will tidy manuscript files. He worries about the cases he won't think of: what happens when the agent tries something that no rule mentions?

Under NVIDIA OpenShell, the attempt is blocked. OpenShell, NVIDIA's open source secure runtime software for AI agents, blocks everything unless a rule allows it. The administrator writes down what is permitted, and anything he leaves out stays closed.

Anthropic's September 28, 2026 post describes how this works. OpenShell checks each tool an agent tries to use, and it applies rules to the files, network connections and data the agent accesses. The rules are enforced outside the agent. OpenShell also logs every decision it allows or blocks, so the administrator can read the log to see both what went through and what was stopped.